**Arguments of `anthropic_beta_tunnel_certificate`**

`anthropic_beta_tunnel_certificate`, the Anthropic Terraform provider's resource for a CA certificate attached to a tunnel, takes three arguments. Two are required and of type String: `ca_certificate_pem` and `tunnel_id`. The third, `betas`, is optional. A typical configuration reads `tunnel_id` from the `id` of an `anthropic_beta_tunnel` resource and supplies `ca_certificate_pem` through a variable.

```terraform
variable "tunnel_ca_pem" {
  type        = string
  description = "PEM of the CA certificate that your gateway's server certificate chains to."
}

resource "anthropic_beta_tunnel_certificate" "example_beta_tunnel_certificate" {
  tunnel_id          = anthropic_beta_tunnel.example_beta_tunnel.id
  ca_certificate_pem = var.tunnel_ca_pem
}
```